**Writing a change runbook for revoking a certificate authority on our MCP tunnel in Claude Enterprise. What belongs before the step where I message an Owner?**

Add a step that prints the certificate authority (CA) fingerprint on each install of the tunnel stack. If the tunnel runs on two clusters, that means two fingerprints. Compare each with the CAs under **Certificates** on the tunnel's page, and only then ask an Owner (Owner or Primary Owner) to revoke.

The order matters because requests fail immediately on any install that still uses a revoked CA. They keep failing until an Owner adds that CA again or you replace it. On a release before 3.0.0, get the fingerprint from your Anthropic account team, and revoke no certificate until then.